Finding out from your back end whether a customer is linked to your app in the Claude Platform OAuth beta takes one HTTP request. You need the customer's user profile ID (`uprof_…`), your app's client ID, and the access token of your operator service account, shown below as `ANTHROPIC_AUTH_TOKEN`.

```bash
curl "https://api.anthropic.com/v1/user_profiles/uprof_01HV9Z?oauth_app_id=clid_01ABcDeFgHiJkLmNoPqRsTuV" \
  -H "authorization: Bearer $ANTHROPIC_AUTH_TOKEN" \
  -H "anthropic-version: 2026-10-21" \
  -H "anthropic-beta: user-profiles-search-2026-08-30"
```

The client ID goes in `oauth_app_id`, and the `anthropic-beta` header is set to `user-profiles-search-2026-08-30`. The endpoint being called is `GET /v1/user_profiles/{id}`.